After sending a label photo and a custom tool to Claude, a junior developer at a recipe website printed the whole response object and began copying numbers out of it by eye.

The Claude Cookbook's vision-with-tools recipe (Claude API, Python SDK, `claude-opus-5-5`) reads the result in code. It checks that `response.stop_reason` equals `"tool_use"`, meaning Claude wants to call a tool. It then searches `response.content` for the first block of type `tool_use`, defaulting to the last block. The block's `.name` gives the tool name and `.input` gives the extracted values.

```python
if response.stop_reason == "tool_use":
    last_content_block = next(
        (b for b in response.content if b.type == "tool_use"), response.content[-1]
    )
    if last_content_block.type == "tool_use":
        tool_name = last_content_block.name
        tool_inputs = last_content_block.input
```

The recipe also keeps an `else` fallback for the case where no tool was called, printing "No tool was called. This shouldn't happen!"